**New to this codebase: the Java build lists `anthropic-java-foundry` and `anthropic-java-aws`. What versions go with `anthropic-java` 3.0.0?**

**Answer:** Set both to 3.0.0. The companion artifacts use the same number as the core `com.anthropic:anthropic-java` artifact, whose 3.0.0 release is the first on Claude API version `2026-10-21`. Six companions follow this rule:

- `anthropic-java-bedrock`
- `anthropic-java-vertex`
- `anthropic-java-aws`
- `anthropic-java-foundry`
- `anthropic-java-google-cloud`
- `anthropic-java-mcp`

Search the build for all six names, and update the ones you find in the same upgrade as the core artifact. Before touching anything, check whether the project calls a model numbered 4.6 or lower on Amazon Bedrock. Such calls stay on the SDK version in use today until they switch to a Claude 4.7 or later model.